Tomasz, a site reliability engineer, has watched Claude Code retry with backoff when the API applies a short-lived throttle. Today a request fails at once in his terminal with `spend limit reached`, and he suspects that retrying is broken.

Nothing is broken. His team reaches Claude through a Claude apps gateway, whose operator sets spend caps. When the gateway blocks a request because a cap has been reached, it answers with an HTTP `429` response and marks that response with:

```text
x-should-retry: false
```

Because of that marker, Claude Code in the terminal shows the `spend limit reached` message without retrying. The gateway keeps blocking until the operator raises the cap, or until the cap resets if it is above $0, so Tomasz should check the message for a reset time or contact the operator.